All 12 plugins in Anthropic's claude-for-legal repository draw on one common set of company facts: name, industry, jurisdictions, practice setting and stage. An edit to any of them therefore reaches beyond the plugin where it was requested. For that reason `/regulatory-legal:customize` has Claude tell the user that all 12 plugins are affected, and it directs the change to the shared file, `~/.claude/plugins/config/claude-for-legal/company-profile.md`.